Internal annotations should come out of a material contracts disclosure schedule before it is delivered. The reason is that a schedule delivered as an exhibit to the executed purchase agreement becomes a deal document, and a deal document of that kind is not privileged. This position and the instruction to remove annotations are stated in the `material-contract-schedule` skill, which belongs to the corporate-legal plugin in the GitHub repository anthropics/claude-for-legal.